**Q: MCP seems to have several overlapping ways to say "still working on it." Is there a plan to make them fit together?**

There is, and the maintainers name the same concern. The Model Context Protocol (MCP) has Tasks, `subscriptions/listen` and progress notifications, spread across multiple Working Groups. The roadmap updated 2026-11-16 describes the risk as three answers to "the server isn't done yet" that don't share a lifecycle, a cancellation model or an error surface. Its response is a planned composition review, run by the Tasks & Events and Transports Working Groups together with the Agents Interest Group. The review aims to make primitives in the making, such as Tasks and Triggers, compose cleanly with each other and fit concrete use cases. It is a plan, not a firm commitment.